`GoogleCloudClientOptions.SkipAuth` in C# corresponds to `skip_auth`, a setting of the SDK client for Claude Models on Google Cloud (Anthropic managed). With it set, the client sends no `Authorization` header, which suits requests that pass through a proxy that attaches the token. TypeScript and PHP write `skipAuth`, Go writes `SkipAuth`, Java writes `.skipAuth()`, and Rust writes `.auth(Auth::None)`. The setting can't be combined with credential options such as a token provider or a Google credentials object. The `ant` CLI offers nothing equivalent.